The Analytics API can report Claude Tag channel spend per Slack user. It attributes the work Claude does in channels to individual Slack users, a view that claude.ai doesn't offer, since claude.ai shows Claude Tag spend per channel only. This per-user pull is for organizations on a Claude Enterprise plan. The attribution is a reporting view: channel work itself still bills to the organization's usage balance, not to any user's seat.